**Our logs mention `Converse` and `InvokeModel`. Are those two different Bedrock products?** *I inherited a service that calls Claude on AWS and I'm mapping out what it talks to.*

They are two APIs on the same endpoint. On Amazon Bedrock, both `InvokeModel` and `Converse` for Claude models live on `bedrock-runtime`, so seeing either name tells you that's the endpoint your service uses.

While you map the service, note how streaming works there. The `bedrock-runtime` endpoint uses AWS event-stream encoding, not SSE streaming. SSE belongs to the other Bedrock endpoint, `bedrock-mantle`, which serves Claude through the Messages API instead.